After 45 minutes of quick edits in the StockPilot workshop, a mobile developer named Grace has lost track of what she changed in the inventory agent. She wants to review it before anything is shared.

The submit-solution skill in the GitHub repository anthropics/cwc-workshops makes that review its second step. Claude shows her the difference between her starter agent and `main`:

```bash
git diff main -- agent-decomposition/agents/starter/agent.py
```

Claude then walks through the diff briefly, covering which tools she dropped, which skills she enabled and which subagent approach she wired. An empty diff means she has not edited the starter agent. In that case the skill tells Claude to ask whether she worked in a different file. It also tells Claude not to open the pull request until she has seen the diff and the body.